"Avoid Duplication" is one of the code best practices in the mcp-builder skill's Node/TypeScript guide (anthropics/skills, for projects already on v1 of the MCP TypeScript SDK). Its first rule reads "NEVER copy-paste similar code between tools." Similar logic that is being written twice is to be extracted into a function. Pagination, filtering, field selection and formatting should be shared among tools, and authentication/authorization logic should be centralized.